Rotation within the same customer-managed encryption key (CMEK) happens entirely in the customer's key management service (KMS), at whatever times the customer picks. Claude requires no update or other action when the key material changes this way, and there is nothing to undo afterward. One precaution applies to the rotated key: earlier key versions should stay enabled.